**On the Claude API, is the Managed Agents model list for interleaved thinking shorter than the Messages API list?**

For models where the feature is available outside beta, the two lists match. Interleaved thinking, which lets Claude reason after a tool result before acting again, is supported in both APIs on:

* Claude Opus 4.6, 4.7, 4.8, 5, 5.5 and 5.6
* Claude Sonnet 4.6, 5, 5.5 and 5.6
* Claude Haiku 5.5
* Claude Fable 5, 5.1 and 5.2
* Claude Mythos 5, 5.1, 5.2 and Claude Mythos Preview

Only the Messages API has a beta entry, for Claude Opus 4.5 and Claude Haiku 4.5, and it needs the deprecated extended thinking and a beta header.